A market-research firm runs long sessions in Claude Managed Agents and charts how many tokens go to compaction, the condensing of a session's context. Its query looks for the model name and token counts on the span that represents the compaction, and those values are no longer there.

They moved. As of December 16, 2026, Claude API tracing, which exports OpenTelemetry spans to a destination the organization configures, covers compactions in Managed Agents sessions. A compaction's model and token usage are now on the spans for the model requests that it makes. The compaction span is named:

```
anthropic.compaction
```

Any query that reads model or token usage from `anthropic.compaction` needs updating. The firm should rewrite its chart to take both values from the spans for the compaction's model requests, and check its alerts and saved reports for the same assumption.